Théo, an independent game developer on a Max plan, realized in the middle of a Claude Code session that he couldn't remember what privacy choices he had made when he signed up. He wanted to look them over without hunting for the right page.

The Claude Code command `/privacy-settings` is the direct route. It lets him view and update his privacy settings, or get a link to those settings on claude.ai:

```
/privacy-settings
```

Access depends on the plan. The command is available only to Pro, Max, and Ultra plan subscribers, so Théo's Max subscription qualifies. When a friend asked why she couldn't use the same command, Théo's first question was whether her account was on one of those three plans.